Archiving a session in Claude Managed Agents (beta) keeps its history. Managed Agents holds session history until the session is deleted. If you want the events after deletion, use the events API to copy them into your own logs first. Deletion also has a precondition: a session whose status is `running` cannot be deleted.